Three networks matter to a veterinary appointment-booking product: the production servers, the CI runners, and the office where its engineers sit. Its admin wants Claude API requests accepted from those three and refused elsewhere, and wonders whether each address needs its own trip through the form.

IP allowlisting, a beta feature, accepts several entries at once. With the **IP allowlist** toggle on, the admin clicks **Add entry** in the Claude Console (a Claude Enterprise owner clicks **Add IP range** in claude.ai) and types one or more addresses or ranges with commas between them:

```
203.0.113.5, 203.0.113.0/24, 2001:db8::/32
```

Pressing Enter adds them. Clicking **Save** and confirming finishes the job. The list should include every network that servers, CI, and users connect from, along with the network the admin is on while making the change.